The first attempt failed because a file path had a typo. A developer at a fitness-coaching app, who was checking whether last night's database copy is usable, has fixed the path and is tempted to press the up arrow and load into the same spare database again.

For a backup test of self-hosted Claude Managed Agents on Kubernetes, the retry begins with a fresh second database. After fixing the cause, drop it, then repeat both the create step and the load step:

```sql
DROP DATABASE <database>_restored;
CREATE DATABASE <database>_restored OWNER <role>;
```

The database administrator creates the database while connected to `postgres`, and the developer reruns the command that pipes `age` into `pg_restore`.

Once the backup loads with no error, the test is over. The database administrator deletes the second database with the same `DROP DATABASE <database>_restored;` statement, and no server is started on it at any point.